The computer use loop in the Messages API runs in repeating steps. Claude asks for a screenshot. The developer's program takes one and sends it back as an image. After looking at it, Claude sends the next action, such as a click at given coordinates or some text to type. The program carries out that action, and the cycle continues until the task is done. Structurally it is the ordinary tool loop, except that some of the results are screenshots.